Marco is evaluating Claude Code on an Enterprise plan for his software consultancy and has not signed anything yet. He has a list of questions about whether Anthropic could avoid storing his team's prompts and generated code, and he was not sure who to send them to as someone who is not yet a customer.

His questions are about zero data retention (ZDR), an arrangement, subject to Anthropic's approval, under which Anthropic does not store inputs or outputs except where needed to comply with law or combat misuse or harm. The contact point is Anthropic's Sales Team. That applies to current and prospective customers alike, both for Claude Platform and for Claude Code on Enterprise plans. If his consultancy will run more than one organization, he should mention that too, because requests are reviewed per organization.